`--kty` and `--size` are the flags of `az keyvault key create` that change when the Azure Key Vault key for Claude's customer-managed encryption keys (CMEK) is RSA rather than AES. Replace `--kty oct-HSM --size 256` with `--kty RSA-HSM --size 3072` in a Premium vault, or with `--kty RSA --size 3072` in any vault. `<ORGANIZATION_UUID>` is your lowercase Anthropic organization ID. This example uses the Premium-only form:

```bash
az keyvault key create \
  --vault-name <your-vault-name> \
  --name <your-key-name> \
  --kty RSA-HSM --size 3072 \
  --ops wrapKey unwrapKey \
  --tags anthropic-org-<ORGANIZATION_UUID>=true
```